A mobile developer has just fixed a crash that passed through review unnoticed. He now wonders how well his review tool does on his own app's code, and whether this miss was unusual.

The `/eval-builder` command in Claude Code, which Anthropic announced in beta on December 14, 2026, lets developers check how `/code-review` performs on their own code. Anthropic gives this moment as an example of when to run it: after a bug slips through review.

The check rests on the developer's own history. `/eval-builder` helps build a test set from old pull requests that introduced bugs he later fixed, runs `/code-review` on each pull request as it was at merge time, and reports which bugs `/code-review` would have caught. He needs an eligible Claude subscription to use the beta.